**Q: I hand-edited a geometry estimate for a part adapted from an older model and left `base_model_ref` empty. Why did claude-for-manufacturing's `quote-build` refuse to use it for hours?**

The plugin's geometry estimate contract covers exactly this combination. When `origin` is `adapted_from_prior` and `base_model_ref` is null, rung 3 of `quote-build`'s hours ladder is blocked for that line. The contract's reason is that an adapted model which does not say what it was adapted from cannot be checked. The field should name the prior model, as the contract's path B sample does:

```yaml
model:
  origin: adapted_from_prior
  base_model_ref: "fusion://Fairview/parts/PN-4402-A v7 (version read again after the run: v7)"
```